A bookkeeping app wants to show users what its Claude agent is doing between ledger lookups, without showing the reasoning. The developer tries `display: "updates"` on `claude-fable-5-2` and receives a 400 `invalid_request_error`.

The value is right, but the request lacks its beta. Without `thinking-display-updates-2026-08-18`, the Claude API answers `"updates"` with the same 400 `invalid_request_error` that it returns for an unknown `display` value. The error can therefore look like a typo when the beta header is what's missing.

Once the beta is sent along with thinking `display: "updates"`, every `thinking` block that has text is a progress update, meaning a short note that Claude writes before a tool call. The app's rule becomes simple: show each `thinking` block with text as a status line, and skip the empty ones.